`anthropic-version` and `x-api-key` are the two headers listed for the Claude Compliance API's List organization users endpoint, `GET /v1/compliance/organizations/{org_uuid}/users`. The `anthropic-version` header is a string, for example `2026-10-21`, and it is not marked optional. The `x-api-key` header is also a string but is optional.